Three misconceptions and no more than five sub-skills go into a math lesson made with the `k12-lesson-plan-creation` skill from anthropics/k12-teacher-skills. Each misconception is reduced to what the student does and how the teacher responds, reworded; these come from `find_misconceptions_for_standard(caseIdentifierUUID, subject="Mathematics")`, or from training knowledge when that call finds none. The sub-skills label the look-for rows of the observation template and form the SWBAT ("students will be able to") bullets, with the rest discarded. They come from the Learning Commons Knowledge Graph call `find_learning_components_from_standard(caseIdentifierUUID)`.